`/logout` signs you out of Claude Code completely, and it is the first step of a clean re-authentication. The full sequence has three parts: run `/logout`, close Claude Code, then restart it with `claude` and complete the authentication process again. Use this reset when login fails and the cause isn't clear, since it resolves most such cases.